`decided_at` is a required timestamp with time zone on the selection record in Anthropic's claude-for-manufacturing plugin, the record of a buyer's choice among supplier bids. It marks when the buyer stated the decision in the conversation. The supplier-bid contract covers one conflict: where the buyer gives a date that the session clock disagrees with, the record uses the buyer's date and marks the time as not known. A sample value from the contract:

```yaml
decided_at: 2026-10-27T10:05:00-04:00
```